The "not sooner than" retirement date is the earliest day on which a Claude model can be retired on the platforms that Anthropic operates. For the latest models:

- Claude Haiku 5.5: October 7, 2027
- Claude Fable 5.2: November 9, 2027
- Claude Opus 5.6: December 21, 2027
- Claude Sonnet 5.6: December 21, 2027

Anthropic's commitment does not extend to partner-operated platforms, which set their own dates.